Teachers using a school-timetable product complain about two things. Simple room lookups feel slow, and full-term schedules come back with clashes. Both features call Claude Opus 4.5 with the same reasoning allowance of 6,000 tokens, a number somebody picked on day one.

That allowance is `budget_tokens` in extended thinking, the deprecated setting for earlier models, and the two jobs call for different starting points. Short tasks such as the room lookup should begin near 1,024 tokens, which is the minimum. Complex tasks such as the term schedule should begin at 16,000 or more, with `max_tokens` set higher than the budget. The developer then adjusts each value from real results.

Raising the number without limit is not the fix. A larger budget allows more reasoning, but the returns diminish and latency grows. Budgets over 32,000 tokens belong in batch processing to avoid timeouts.